**Worked example: Claude Fable 5 is blocked halfway through a tool call**

An agent streams a reply from Claude Fable 5. The model has emitted a `thinking` block, some text and the start of a `tool_use` block when a safety classifier blocks the request mid-stream. The app wants Opus 4.8 to finish the turn.

**What must not be sent onward.** The `tool_use` block was cut off, so its JSON cannot be parsed. The `thinking` block belongs to another model and will break the next call. Any `thinking`, `tool_use` or other blocks that appear before the fallback should be omitted.

**Finishing by hand, without server-side fallback.** Pasting the partial response into history as a completed assistant turn is the wrong move. After a mid-stream block, `stop_details` includes `fallback_has_prefill_claim: true`. That grant lets the following Opus 4.8 request append the partial output as an assistant prefill and continue from where Fable 5 stopped, which Opus 4.8 requests normally do not allow.

**Finishing with the Python SDK middleware.** With the Anthropic Python SDK's beta refusal-fallback middleware on the client, the state and the stream are opened together. On a refusal, the fallback model's events are spliced onto the same open stream, so the loop keeps reading.

```python
from anthropic import Anthropic, BetaFallbackState, BetaRefusalFallbackMiddleware

client = Anthropic(
    middleware=[BetaRefusalFallbackMiddleware([{"model": "claude-opus-4-8"}])],
)
state = BetaFallbackState()

with (
    state,
    client.beta.messages.stream(
        model="claude-fable-5",
        max_tokens=1024,
        messages=[{"role": "user", "content": "Hello, Claude"}],
    ) as stream,
):
    for event in stream:
        if event.type == "text":
            print(event.text, end="", flush=True)
    final = stream.get_final_message()
print(f"\nserved by: {final.model}")
```

The last line prints the model that served the turn. The middleware is mutually exclusive with the server-side `fallbacks` parameter.